**Review questions for a Zoom Video SDK iOS app**

The video-sdk skill of the partner-built Zoom plugin for Claude, found in the anthropics/knowledge-work-plugins repository on GitHub, offers design guidance for iOS apps that use the Zoom Video SDK. The questions below turn that guidance and the plugin's recommended architecture into checks for a code review.

1. *Where does the SDK-specific logic live?* The plugin recommends a coordinator or store layer whose job is to keep logic specific to the Zoom Video SDK isolated. Code of that kind found outside the layer departs from the recommendation.

2. *Where do the delegate callbacks go?* Delegate callbacks are the calls through which the SDK reports back to the app. In the recommended architecture they flow into the same layer, named the Session Store / Coordinator, that calls the SDK, which closes a loop between the store and the SDK.

3. *How are join, start and leave handled?* The guidance reads: "Keep join/start/leave actions explicit and serial." A reviewer checks that each of the three is a deliberate action and that they run one after another without overlapping.

4. *What decides which participant tiles appear?* According to the plugin, tiles should be rendered "from delegate-driven state only", meaning state that the SDK's delegate callbacks have updated. The word "only" excludes any other basis for drawing a tile.

Questions 2 and 4 depend on each other. The callbacks have to reach the store for delegate-driven state to exist there, and that state is what the tiles are meant to show.